**Q: What does Claude Code do if my MCP server answers a task status check with error `-32602`?**

Claude Code reads JSON-RPC error `-32602` in reply to `tasks/get` as an unknown task ID. It doesn't give up at once. For a task in the background outside the cloud, it keeps asking for up to five minutes, then reports the outcome to Claude as unknown. In cloud sessions and claude.ai chats, expect about five minutes of retries as well, followed by a report that the server no longer knows the task.

Reserve that code for IDs your server really doesn't recognize, since Claude Code will interpret it that way regardless of what caused it.